A nurse coming off a long shift wants to make chicken with a pan sauce and a vegetable side from a recipe she found online. Her trouble is getting three things to finish together on different burners.

Gambit Robotics' kitchen device handles this in a typical session, as Anthropic's case study describes it. First, Claude reads the recipe from a photo, a URL or voice input, so her link would work, and it pulls out the ingredients, steps, times and temperatures. Next it structures the recipe into prep steps, cooking steps and components such as protein, sauce and sides. Then it builds a live timeline of actions: add, stir, flip, reduce heat, remove. Those actions are sequenced across burners, which addresses the coordination that she finds hard.